**Q: I manage a regional sales team. What does the Endgame plugin for Claude offer for forecasts and shaky deals, and can I scope it to a region?**

The skill to look at is `pipeline-review`. According to the Endgame plugin's listing in the Claude marketplace, it reviews active GTM (go-to-market) pipeline for reps, managers, teams, segments, regions, accounts or time periods, so a regional scope is among those named. The same list allows a review for a single rep, one account or a given period. The skill is meant for requests about pipeline review, forecast inspection, deal risk or slip risk, which covers both your forecast question and your concern about shaky deals. The description specifies active pipeline.